# How to clean up and prevent unwanted Claude Tag channel joins

These steps are for an admin who finds Claude in a Slack channel where it isn't wanted and needs tighter control over later joins.

**1. Review auto-join patterns.** An auto-join channel pattern is an admin-set pattern that makes Claude join public channels whose names match it. If one caused the join, look over the patterns in Claude Tag settings, on the **Advanced** tab of the workspace's page or of the **Slack** page.

**2. Consider approved drafts.** A member may have asked Claude, in a direct message, for a message to a public channel that Claude wasn't in. Selecting **Approve and post** publishes it in the channel the member named and makes Claude join that channel too.

**3. Take Claude out, or silence it.** The right action depends on the switches in settings.

* To remove Claude, run this in the channel:

  ```
  /remove @Claude
  ```
* With per-channel switches, turning off **Enable Claude Tag in this channel** for the scope stops Claude from responding there, and that holds even if it's added again.
* If the **Slack** page shows a single **Respond in channels** switch and no per-channel ones, remove Claude and add a blocked channel pattern for the channel's name.

**4. Ask for invites in place of buttons.** Joins made through **Add to channel** or **Approve and post** are logged under the Claude app with no inviter. To have each join in Slack's audit log tied to a person, tell members to use:

```
/invite @Claude
```

Slack records that as the inviting member's action.